A ski-resort operator's analytics engineer has a helper that chops long date ranges into 31-day pieces, refuses dates more than 456 days old, and stamps a "last updated" time on the dashboard. It was written for the legacy Claude Enterprise usage and cost reports, and she expects to redo it for the newer endpoints.

The helper can stay. The Usage and Cost Analytics API (beta; `/analytics/usage` and `/analytics/cost`) keeps these from the legacy reports:

- the earliest date (`starting_at` on or after January 1, 2026)
- the 456-day lookback
- the 31-day maximum span per request
- `data_refreshed_at`, the timestamp after which usage is missing or partial
- the metric and amount fields
- the user `actor` fields

Her column mappings keep their field names, but the paths change: dimensions now sit in each row's `group`, and metrics in `usage` or `cost`.